`Ctrl+O` switches the whole Claude Code transcript to the expanded view. The shortcut is there because, by default, the transcript collapses each tool call into a short summary, such as the command Claude ran and a line count of its output. Press it when you want the details behind those summaries.